**Q: I'm building a client that has to work across clouds. Where can I retrieve a Claude skill by ID, and does the auth change?**

The Get Skill operation (`GET /v1/skills/{skill_id}`) has documented requests for four platforms, and each one authenticates in its own way:

- **Claude API** (`api.anthropic.com`): an API key sent as `Authorization: Bearer $ANTHROPIC_API_KEY`.
- **Claude Platform on AWS**: AWS SigV4 request signing with AWS credentials.
- **Google Cloud (Anthropic managed)**: a Bearer token from `gcloud auth application-default print-access-token`.
- **Microsoft Foundry**: an `api-key` header.

The hosts differ as well, and Google Cloud and Foundry add path prefixes. All four example URLs end in `/v1/skills/$SKILL_ID`, and all four requests send `anthropic-version: 2026-10-21`.